While reading server logs for a travel blog network, an operations analyst spots a crawler that calls itself ClaudeBot. She wants evidence beyond the name that the requests really come from Anthropic, the company behind Claude.

Anthropic provides a list of IP addresses for its web crawlers, linked from the Claude Help Center article on web crawling. She takes the source IP address from the log entry and compares it with that list. A match indicates that the crawler is coming from Anthropic.

The list helps her identify traffic, but it is a poor tool for opting out. Blocking those addresses may not work correctly or persistently, since it impedes Anthropic's ability to read robots.txt, the file of crawler rules. To opt out of ClaudeBot, Claude-User or Claude-SearchBot, she would have to modify robots.txt.